**No automatic opening, no background preview**

Kwame is polishing an IDE plugin that connects to tool servers. When a server sends a link for the user to authorize an account, he would like to load the page in the background for a preview and hide the address behind a "Continue" button.

Both ideas conflict with URL mode elicitation in the Model Context Protocol (MCP). In this mode, a server provides a URL for the user to open, and the interaction happens out of band, which suits flows such as credential entry or third-party OAuth authorization. Under protocol version `2026-07-28`, clients show the full URL, gather the user's explicit consent before opening it, and never fetch it automatically.

Kwame changes his dialog to print the whole address and to open it only after the user agrees. He drops the preview, since building one would mean fetching the URL automatically.